Granting identical access to all of an organization's Claude Tag agents does not require a separate pin per agent in the sample gateway from anthropics/claude-tag-wif-gateway-sample. One entry keyed by the full subject prefix, `wimse://identity.anthropic.com/org/<YOUR_ORG_ID>/agent/`, covers them all. To keep an organization ID from matching another ID that shares its opening characters, the gateway will not start unless the prefix is complete and finishes with `/agent/`. The entry goes under `organization_principals` in the config, and the example config includes a commented-out one.